**How can a Claude Code mod tell whether its pane really opened?**

*My mod opens a pane from a timer. On narrow terminals it doesn't appear, and I'd like a fallback. Is there a way to detect that?*

Check what `$.ui.open` resolves to. A pane that appeared gives `{ isPlaced: true }`. A pane waiting for a wider terminal gives `isPlaced` as `false`, plus a `reason` string explaining why. The waiting pane shows up when the user opens it or widens the terminal.

For the fallback, `$.ui.toast` shows a toast notification without opening any pane:

```javascript
const result = await $.ui.open({ id: 'hello-tabs' })
if (!result.isPlaced) {
  $.ui.toast('Your message')
}
```

A toast by itself also fits when you only want to say that something is available.